**`git worktree add` fails when Claude runs it in a Claude Desktop Code session. Bug?**

It's an intended restriction on sandboxed shell commands. Claude Desktop v5.11492.5 (2026-11-13) changed Code sessions so that three worktree commands fail when run in the sandbox:

```
git worktree add
git worktree move
git worktree remove
```

The same release limited commits. A sandboxed commit fails if it is made in a worktree that the session was neither started in nor given. When a commit errors out after the update, check which worktree it targets. If it's one that the session didn't begin in and was never handed, this rule explains the failure.